**Q: Hundreds of scanned-in product manuals, nobody waiting on the answers in real time. What Claude feature suits that?**

Reach for the Message Batches API. It lets an application hand Claude many PDF requests in a single submission, where each entry is an individual request holding a PDF and a prompt. In the Python SDK, the call is `client.messages.batches.create`.

Batches run asynchronously, which matches a job with no one waiting. Submitting the batch doesn't return Claude's answers. You check progress afterward and retrieve the results once processing ends.

The usual PDF advice still helps with manuals: use standard PDFs without passwords or encryption, make sure that text is legible, rotate pages upright, and split large files into chunks when needed. If you'll query the same manual repeatedly, prompt caching is the other scaling option to consider.